**Header-only run (Claude API, preserved thinking)**

A header-only run sends the beta header `thinking-binding-controls-2026-08-01` without a mismatch setting. On a request that gets no error, prefix-check failures, meaning history changed before a replayed `thinking` block, are recorded as `thinking_mismatch_allowed` and nothing is dropped. The run finds edits in production but cannot measure what enforcement costs. That requires the field below, spelled exactly, since it is the only documented name:

```json
"thinking": {"block_binding": {"prefix_mismatch_behavior": "drop_block"}}
```